"Stream-first" is the name for the order in which a Claude Managed Agents (beta) client should make its two calls: connect to the session's SSE (Server-Sent Events) stream, and only then send events. In this TypeScript sketch, `openStream` and `sendMessage` stand for helpers that open the SSE connection and post a user message.

```ts
const stream = await openStream(sessionId);
await sendMessage(sessionId, text);
```

The order matters because a stream carries only events that happen after it opens. Swapping the two lines means that anything the session emits between the send and the connection is absent from that stream.